**Is a retried Inference hooks delivery re-signed with a new ID? I'm trying to work out how to dedupe my verdict records.**

A retry arrives with the same `webhook-id` and the same signature as the first attempt, so `webhook-id` works as your idempotency key. Retries happen in just one situation in Inference hooks, the Claude Enterprise feature that asks your AI security server for allow or deny verdicts. Anthropic retries only when the connection attempt fails, exactly once, after a 100ms delay, within the same timeout budget. After your server has responded, whether with a verdict or an error status, that exchange is never sent again.